After an acquisition, an accounting-automation firm has two Anthropic organizations, each serving its own clients with Claude. They aren't linked in Anthropic's Verification Portal. The firm wants to offer zero data retention (ZDR) to eligible clients of both, and a developer suggests linking them as a trial and reversing it if it proves awkward.

A trial won't work, because a company can't undo a link itself. The decision comes first, and there are two routes to accepting the Platform Zero Data Retention terms:

* **Keep them separate:** an admin accepts the terms in each organization.
* **Link them:** the firm checks for reasons to wait, links the organizations at https://portal.anthropic.com/linked-accounts, and accepts once.

On the linked route, acceptance happens in an organization on the Claude API and covers every linked organization set to **Customer use**, except HIPAA-ready ones.